# Decision guide: approval controls for the unified Claude experience

Enterprise admins who turn on Chat and Cowork unified, the experience that lets one Claude conversation move from chat into a cloud sandbox, have four controls in Organization settings over what Claude may do without asking. Choose by the outcome you want.

**Block a connector, gate it, or restrict it by role.** Use connector policies: Blocked, Needs approval, and per-role restrictions. Anthropic enforces them outside the sandbox, on every connector call.

**Stop members from granting standing approvals.** Turn off *Always allow for connector tools*. Members then can't approve a connector tool permanently, and Claude asks each time. Two cases fall outside this setting: scheduled tasks, and tasks running on a member's computer in Automatically approve mode. For scheduled tasks in the cloud, limit the tool by setting it to Needs approval or Blocked.

**Stop Claude from approving its own actions.** Turn off *Allow "Automatically approve" mode*. The user then has to approve each action, whether it is using a tool, editing a file or browsing a website.

**Stop Claude from acting with no approval step.** Turn off *Allow "Skip all approvals" mode*. Users lose the option of letting Claude use tools, edit files or browse websites without asking. In the unified experience, this setting specifically applies to scheduled tasks and the built-in browser.

| Goal | Control |
|---|---|
| Limit one connector tool, including in cloud scheduled tasks | Needs approval or Blocked |
| No standing approval for a connector tool | Always allow for connector tools: off |
| User approves each action | Allow "Automatically approve" mode: off |
| No acting without asking, in scheduled tasks and the built-in browser | Allow "Skip all approvals" mode: off |